**One of my test dreams in Claude Managed Agents is still running and I want it off my list. Archive should stop it too, right?**

Archive does not stop anything. A dream is the research preview job that reorganizes a memory store from past sessions, and it can be archived only after reaching a terminal state. Calling archive on a dream that is `pending` or `running` returns 400.

Use two calls, in this order, with the Python SDK:

```python
client.beta.dreams.cancel(dream.id)
client.beta.dreams.archive(dream.id)
```

The cancel call moves the dream to `canceled` immediately. Since `canceled` is terminal, the archive call is then accepted, and the dream drops out of default list responses. Be sure before the second step, because there is no unarchive.